**Runner or manual loop: what's the rule?**

*Messages API, custom tools. Which approach do I pick?*

Start from the tool runner. It is the recommended default for any custom-tool agent on the Messages API, and it is available in beta in the Python, TypeScript, Java, Go, Ruby, PHP and C# SDKs. It calls Claude, runs the requested tool functions and returns the results until Claude stops calling tools.

Write the manual agentic loop, where your code performs those steps, if the agent needs any of these:

- human-in-the-loop approval of tool calls
- custom logging
- conditional execution of tools

Two other cases also need your own loop: async tools, which the runner doesn't support, and Rust, which has no runner.